Fundraisers at a nonprofit use an agent to draft grant applications. Once an application is submitted, nobody should be able to send that conversation more instructions, yet next year's team will want to read how the draft evolved. The developer's first plan was to copy the transcript elsewhere and wipe the original.

Each conversation is a session in Claude Managed Agents (beta, header `managed-agents-2026-04-01`), and archiving fits this case. An archived session accepts no new events, but its history is preserved. In the Python SDK:

```python
client.beta.sessions.archive(session.id)
```

Deleting is the other way to end a session, and it is permanent: the session's record, its events and its associated sandbox are all removed. It suits abandoned drafts that nobody will reread. Neither operation works while the session is `running`.